**Q: MCP already has resource subscriptions. Why invent `events/*` when they could have added filters to those?**

Resources are the wrong shape for it. In the Model Context Protocol (MCP), resources are content-addressed, meaning that a URI maps to a representation, and they have no parameters or cursors. SEP-3415, the Events extension proposal created 2026-10-05, needs filter arguments, replay and three delivery modes (poll, push and webhook). Bolting those onto resource subscriptions would distort the resource model more than a parallel primitive costs, so the proposal defines a new `events/*` primitive. Whether resource subscriptions should later be folded into events is left as an open question.